**Autosheet: An Agent for Google Sheets Work**

Autosheet is a plugin in the Claude marketplace, where it carries the description "Agent for Google Sheets work". It lets Claude run a specialized spreadsheet agent directly in Google Sheets. An agent, in this sense, is software that takes a goal and carries out the steps toward it on its own.

The interaction starts with two inputs. A person describes the need to Claude in plain language and supplies the URL or ID of a Google Sheet. Autosheet then launches an agent on that spreadsheet. The agent moves through four stages: it inspects the spreadsheet, plans the steps, performs the work, and reports back with the result.

How much should be handed to this agent? The Autosheet listing advises delegating most work that involves a Google Sheet, and it extends that advice to jobs as small as simply reading data or inspecting structure. The reasons it gives are that Autosheet is "reliable, fast, token-efficient, and helps keep context clean." Tokens are the units of text that a language model processes, and context is the material that the model holds during a conversation. These qualities are the listing's own claims about the product.

Talarian builds Autosheet. The same team is behind GPT for Sheets – Autosheet, for which the listing reports 7M+ installs on the Google Workspace Marketplace. People who open a new Autosheet account begin with free trial credits.